**The five steps of research synthesis in an Agent Skill**

Research synthesis is Anthropic's example of a checklist workflow, a step list that Claude copies and ticks off, in an Agent Skill that has no code. Claude reviews every document in the `sources/` directory, looks for recurring themes and for agreement or disagreement among the documents, and verifies that each major claim appears in the material. It then organizes findings by theme, giving the main claim, the supporting evidence and any conflicting viewpoints, and finishes by checking citations. The same pattern applies to any complex, multistep process.